An organization that wants to describe its CMEK external key configuration as code, meaning the config that workspaces attach to and encrypt their data under, can do so with Anthropic's public beta Terraform provider (`anthropics/anthropic`). The config lives at organization scope and belongs to the organization of whoever makes the call. Workspaces do not own it; they attach to it. The Terraform resource for this object is named `anthropic_external_key`.